**Refilling the Claude session limit immediately**

When a Claude user's five-hour session limit jumps back to full the moment an offer is redeemed, with no wait for the refill, that is the defining effect of a five-hour reset. It belongs to the family of limit resets, which Anthropic hands out occasionally to eligible plans. Someone who has spent much of a session's allowance and holds this kind of reset can use it to get the whole five-hour limit back at once.